A developer at a restaurant-menu design service keeps a packaging step that copies files into a wrapper folder named exactly like the bundle before each upload to Claude. She would like to delete that step.

The bundle is a custom Agent Skill, a set of instructions, scripts and resources with a `SKILL.md` file that declares its `name`, uploaded through the Skills API on the Claude API. The wrapper was necessary under the `skills-2025-10-02` beta header, which required files to sit inside a top-level directory whose name matched the Skill `name`.

Without the header, `SKILL.md` may be placed at the root of the upload. The stored paths come out the same with either layout. After the service stops sending `skills-2025-10-02`, the wrapper step can go, and while it still sends the header the matching directory remains required.